Four pieces define a UI component in the anthropics/commerce-agents reference code. There is a tool, a `component` string that tells the host what to render, a `payload_model` for validating arguments (found in each role's `tools/presentation.py`), and an `enrich` hook (found in each role's `enrichment.py` and gathered in `PRESENTATION_COMPONENTS`). A single spec per component names all four. That spec is the `PresentationComponent` in `commerce_common/presentation.py`.